**Q: Summary Indexed Documents with Claude: what are the steps?**

The Claude Cookbook guide "Summarization with Claude" (August 7, 2024) lays out this document-level approach to Retrieval-Augmented Generation (RAG) in five steps:

1. **Document summarization:** generate a concise summary of each document in the corpus.
2. **Context window optimization:** ensure that all the summaries fit within the language model's context window.
3. **Relevancy scoring:** ask a model to rank how relevant each summary is to the query.
4. **Reranking:** refine and compress the top-K results, meaning the highest-ranked ones. This step is optional.
5. **Answering:** answer the query at hand.

Only the fourth step is marked as optional.